Tomás teaches secondary school chemistry and has a Claude Pro plan. He has avoided Fable models because on his plan they cost extra, but he has a term's worth of lab worksheets to rewrite.

The Claude Fable 5.2 launch offer gives him a window. Pro plans and standard seats on Team plans normally use Fable models with usage credits. From November 9, 2026 through November 16, 2026 at 11:59 pm PT, all Fable models (Fable 5.2, Fable 5.1, and Fable 5) are included in those plans' weekly usage limits. He can spend up to 50% of his weekly limits on them at no extra cost by selecting one in the model picker.

Once he has used that 50%, or once the week is over, further Fable usage is billed to usage credits if he has them turned on.